`The browser can't return the sign-in to Claude Code automatically. After you sign in, paste the code shown.` is a Claude Code notice from `/login`, `claude auth login`, or `claude setup-token`. The local port on `127.0.0.1` that normally receives the sign-in result couldn't be opened, so the sign-in continues without it. No browser opens, and nothing needs fixing first. Open the URL displayed under the notice in a browser and sign in. The browser then shows a code, which you paste into Claude Code at the `Paste code here >` prompt.